**Q: My script passes hundreds of `actor_ids[]` values to the Claude for Government Compliance API in one call. It used to work and now returns `414`. What are the limits?**

Claude for Government release 2026.11.06.1 introduced them as a breaking change. The gateway API answers `414` when a request's URL is over 8 KiB or when its query string has more than 256 parameters. Exceeding either limit is enough. A longer `actor_ids[]` list on the Compliance API has to be split across several requests, each staying within both limits.

The same release added another breaking size limit: Admin Console requests are limited to 1 MiB, with plugin uploads as the exception.